**Q: How does use-case-triage decide which jurisdictions matter for a proposed AI use?**

It starts from the people affected. The use-case-triage skill in Anthropic's ai-governance-legal plugin (claude-for-legal repository) tells Claude to ask who is affected, whether employees, customers, the general public or specific groups, and where they are. The question about jurisdictions is explicit on this point: "Not just where your company is — where the affected people are."

Claude then checks the use case against every regime listed in the practice profile's `## Regulatory footprint` section, not just the primary one, and flags any conflicts it finds between those regimes.